A finance analyst needs a financial report and assumes a programming tool has nothing to offer her. Anthropic describes Claude Code differently. In its January 22, 2026 article on Agent Skills, it calls Claude Code a coding agent but also "a general-purpose agent that happens to work through code," and it uses a financial report as the example.

For that task, Anthropic says Claude Code can call APIs for research, store data in the filesystem, analyze the data with Python, and synthesize insights. Every one of those steps happens through code, so the scaffolding around the agent becomes as simple as bash and a filesystem. Anthropic adds a caution: general capability isn't the same as expertise, and a gap emerged when it started using Claude Code for real work.